**Reviewing a teammate's URL policy before launch. What gaps should I look for?**

For the browser toolset (beta, in Anthropic's Python and TypeScript SDKs), a production policy needs much more than Anthropic's example host allowlist. The policy is the function that vets `navigate` URLs, and your review should cover areas such as these:

- Clicked links, submitted forms, redirects, and page-initiated requests are visible only to the driver, so look for request interception there.
- Hostnames and URLs taken from page content can be chosen by an attacker.
- Each URL should be parsed the way the browser parses it, not with a plain string split.
- The SDK doesn't check URL schemes, so every unintended scheme must be refused.
- Egress rules on the container are needed for what no URL check can see.